Three strings and one integer come back when a workload swaps its identity provider's JWT through Workload Identity Federation on Claude Platform. The integer counts the seconds left before expiry and is called `expires_in`. The string beginning `sk-ant-oat01-` is the credential itself, `access_token`, which is sent as `Authorization: Bearer <token>`. Another string reports the OAuth scope that the matched federation rule grants, under the name `scope`. The last one, `token_type`, always reads `Bearer`. This reply from `POST /v1/oauth/token` follows RFC 6749 §5.1.